# Incident analysis: two timed-out keep-alive requests on Claude Sonnet 5.5

**Background.** A keep-alive request is a small Claude API call that refreshes the 5-minute prompt cache while a conversation is idle. In Anthropic's September 24, 2026 triage benchmark on Claude Sonnet 5.5, these calls set `max_tokens` to 1. The alternative is the 1-hour cache duration, which has a higher write price and needs no extra calls for pauses shorter than an hour.

**What happened.** In run 3 of the schedule with a 6-minute pause before every turn, the session sent 39 keep-alive requests and 2 of them timed out. Nothing refreshed the cache, so it expired before those two turns.

**Impact.** The session wrote 214,000 tokens to the cache, against 80,000 to 85,000 in runs 1 and 2. It cost 38% more than run 3's 1-hour session.

**Comparison with healthy runs.** Without failures, the penalty on this schedule was much smaller: re-billing the tokens of runs 1 and 2 at 1-hour prices put keep-alive 7% higher. The same method gave 9% to 10% more at 20-minute pauses and 66% to 73% more at 45 minutes, so keep-alive was already the costlier choice whenever every turn followed a pause of 6 minutes or more.

**What remains at stake.** Keep-alive requests did save money when pauses were rare. On Claude Sonnet 5.5 they cost 16% less than the 1-hour setting on average when 5% of turns were paused and 8% less when 10% were, with pauses lasting 6 to 32 minutes. A team adopting them should weigh that saving against the expiry risk, and watch cache-write totals from each response's `usage` fields for a jump like the one in run 3.